**Q: What does the Zoom plugin's `zoom-general` routing step output?**

The Query Routing Playbook, part of the partner-built Zoom plugin in Anthropic's knowledge-work-plugins repository, sets the goal of converting a complex developer query into four outputs: `selected_skills`, `execution_order`, `assumptions` and `next_actions`. These are the fields of its JSON handoff contract, shown in this example from the playbook:

```json
{
  "selected_skills": [
    "zoom-general",
    "zoom-oauth",
    "zoom-meeting-sdk",
    "zoom-webhooks"
  ],
  "execution_order": [
    "zoom-general",
    "zoom-oauth",
    "zoom-meeting-sdk",
    "zoom-webhooks"
  ],
  "assumptions": [
    "embedded meeting experience required",
    "server-side event endpoint available"
  ],
  "next_actions": [
    "confirm OAuth scopes",
    "implement auth/token flow",
    "implement runtime integration",
    "implement event consumer and verification"
  ]
}
```

The first two fields name the chosen skills and their order. The last two record what was assumed about the project and which steps come next.